**Does the Claude Code CLI send usage data or error reports to Anthropic on Claude for Government? What about on first run, before org policy loads?**

No in both cases. For the standalone Claude Code command-line tool signing in through Claude for Government, two layers keep telemetry off. The managed settings that connect the tool to Claude for Government turn off usage telemetry and error reporting to Anthropic from the first launch, which covers the period before a user has signed in. After sign-in, the organization's settings keep both of them off.

This is separate from the tool's working traffic. It still contacts the Claude for Government gateway address, over HTTPS on port 443, for sign-in, organization settings, and model inference.